**Q: My chat UI has a "be brief" toggle that users can hit at any time. How do I lay out the request so the toggle doesn't cost me my prompt cache?**

Keep the top-level `system` field byte-identical across Claude API requests, and put the new instruction behind the cached history as a system-role message:

```json
"system": [{"type": "text", "text": "<stable core>", "cache_control": {"type": "ephemeral"}}],
"messages": [
  ...history,
  {"role": "user", "content": "..."},
  {"role": "system", "content": "Terse mode enabled - keep responses under 40 words."}
]
```

Here `cache_control` marks the cache breakpoint on the stable core, and nothing ahead of the history changes. The `role: "system"` entry follows a user message and ends the array, which is a valid position. This works without a beta header on supporting models and platforms, for example Claude Opus 5.6 or Claude Haiku 5.5, but not on Claude Sonnet 5.